Research, a feature in Claude, can find industry benchmarks so that a marketer can compare campaign performance against them. It works differently from a simple search: Claude dives deep across all of the user's connected tools as well as online sources. The process takes a few minutes and delivers a thorough report with citations that the user can verify.